Microsoft Foundry is one step in the credential order of the Anthropic CLI (`ant`), available in version 2.6.0 or later. Any of three things selects it: the `ANTHROPIC_FOUNDRY_API_KEY` variable, the `ANTHROPIC_FOUNDRY_AUTH_TOKEN` variable, or the `--foundry-resource` flag. `ANTHROPIC_FOUNDRY_RESOURCE` set by itself does not select Foundry. The order is first match wins, so an earlier credential such as `ANTHROPIC_API_KEY` takes precedence.